`actor_sub` and `actor_iss` are claims that can appear in a tool call's agent identity token when self-hosted Claude Managed Agents uses single sign-on. The token, a signed JWT sent to an MCP server or gateway, names the agent, and these claims additionally name the caller that created the session. `actor_sub` is no evidence that the caller approved the call, since each call is chosen by the model.